**Recognizing a successful Workspace archive in the Claude API**

An HTTP 200 status with a JSON body containing `"type": "workspace"` is what comes back when a Workspace archive request succeeds. That body is a Workspace object, and the example success response fills its `archived_at` field with a timestamp, `"2024-11-01T23:59:27.427722Z"`. The Claude API endpoint producing this response is Archive Workspace, which is called with `POST /v1/organizations/workspaces/{workspace_id}/archive`.